Every Monday, a marketing manager named Olivia loses her morning gathering last week's numbers and pasting them into slides before anyone can discuss them.

Claude Cowork, Anthropic's product for handing tasks to Claude, lets her schedule a report once and receive it daily, weekly or monthly. Claude pulls the numbers, compares them with the period before and builds the deck. Anthropic's example prompt on the Cowork product page begins: "Every Monday morning, build last week's marketing readout. Pull web views and signups from Amplitude, and the newsletter, social, and webinar numbers from Marketing/Channel-tracker in Drive." The prompt goes on to request a comparison with the week before, flags on anything that moved more than 10%, a note on anything Claude couldn't pull, and a save to Marketing/Weekly in Drive.